An engineer has reworked some imports in the Anthropic SDK for TypeScript. Everything passes on her machine, but she wants to see the package tried in the other environments where people run and bundle it. The anthropic-sdk-typescript repository has a command for this:

```sh
pnpm test:ecosystem
```

It runs `ecosystem-tests/cli.mts` against real runtimes and bundlers, including Deno, Bun, Cloudflare Workers, edge, browsers and TypeScript 5.0.

Suppose one of the projects in that run fails and she is tempted to flag it as expected so she can move on. The flag is `knownFailure`, and the repository's CLAUDE.md sets a condition on it: a project is marked `knownFailure` only when its fix is already tracked. If nobody is tracking a fix for her failure yet, the mark is not allowed.